**Comparison: connectors and manual routes for four Claude for Small Business jobs**

Each job in Anthropic's Claude for Small Business plugin has its own list of connectors, which link Claude to apps a business already uses. Each also has a route based on material the owner hands over.

| Job and command | Count | Connectors | Manual route |
|---|---|---|---|
| Inbound leads, `/speed-to-lead` | 15 | Apollo, Clay, Emergent, Gmail, Google Calendar, HubSpot, Intuit Mailchimp, Microsoft 365, monday.com, Notion, RingCentral, Salesforce, Trello, Zoho CRM, Zoom | The owner forwards the inquiry and sends the drafted reply. Claude keeps leads in a spreadsheet CRM (customer record). |
| Proposals, `/proposal-builder` | 17 | Apollo, Atlassian Confluence, Canva, Docusign, Google Drive, Microsoft 365, MYOB, NetSuite, Notion, PayPal, Intuit QuickBooks, Square, Stripe, Trello, Xero, Zoho Books, Zoom | Claude builds and prices from an uploaded memo, photos, and a past proposal used as a template. The owner sends it for signature. |
| Marketing, `/social-content-engine` and `/marketing-monday` | 16 | Apollo, Canva, Clay, Gmail, HubSpot, Intuit Mailchimp, monday.com, Notion, PayPal, Shopify, Square, Stripe, TikTok, Trello, Zoho CRM, Zoho Desk | Claude drafts the calendar, captions, and design briefs, and builds the weekly page from exported sales and pasted reviews. |
| Month-end close, `/close-month` | 14 | Expensify, Google Drive, Gusto, MYOB, NetSuite, PayPal, Intuit QuickBooks, Ramp, Shopify, Square, Stripe, Xero, Zapier, Zoho Books | Claude closes from uploaded bank and processor statements. |

Proposals have the longest list and the month-end close the shortest. PayPal, Square, and Stripe appear in every list except the one for inbound leads, while Apollo, Notion, and Trello appear in every list except the one for the close.